"Candidate change" covers every kind of modification proposed in an eval-driven cost-reduction search for a Claude-powered app, whether it is a prompt edit, an effort cut or a model swap. The type of change does not alter the standard it faces. Each candidate displaces the incumbent (the current configuration) only after passing the same three adoption gates: a held-out score within the quality band, a cost strictly lower beyond the registered margin, and measurements that show the predicted mechanism.